Payroll, described as the biggest fixed cost, is better taken from real numbers than guessed from recurring transactions. When Gusto is connected, those numbers are the next run's date, the amount expected and how often pay regularly goes out. A disagreement between Gusto and the ledger is settled in Gusto's favor on timing and amount, and Claude is told to disclose that choice in the output. The rule comes from cash-flow-snapshot, a skill in Anthropic's Small Business plugin.